A lawyer juggling several engagements keeps each one separate, and he wants to know where a contract review will be saved and whether it might draw on another engagement's files. In the privacy-legal plugin of Anthropic's anthropics/claude-for-legal repository, the dpa-review skill answers both, provided matter workspaces are enabled. It loads the active matter's `matter.md` for matter-specific context and overrides, and it writes outputs to that matter's folder:

```
~/.claude/plugins/config/claude-for-legal/privacy-legal/matters/<matter-slug>/
```

The skill also tells Claude never to read another matter's files unless `Cross-matter context` is `on`. Whether workspaces are enabled is set under `## Matter workspaces` in the practice-level CLAUDE.md, and the default for in-house users is `✗`, meaning off.